An auction house catalogs lots in a desktop grid. Its `claude-opus-5-6` agent should move down several rows at once, yet the cursor only ever advances one row, because the developer's Python driver ignores the repeat count.

In the Claude Python SDK's beta computer toolset, a subclass of `BetaAbstractComputerToolset20260801` handles the inputs like this, with `self.display` as the developer's desktop wrapper:

```python
def left_click(self, context, input) -> None:
    self.display.click(input.coordinate, input.text)

def type(self, context, input) -> None:
    self.display.type(input.text)

def key(self, context, input) -> None:
    self.display.press(input.text, input.repeat or 1)
```

`key` presses `input.text` `input.repeat or 1` times, and `type` types `input.text`. For `left_click`, `input.coordinate` is `[x, y]`, or `None` to click at the cursor, while `input.text` is a modifier to hold, such as `"shift"`. It returns `None`, and the model reads "Clicked." Implementing `type` or `key` requires a `confirm` callable unless `configs` turns them off.